**Why the implicit default-workspace membership is missing from the results**

An admin who lists a workspace's service accounts through the Claude API and looks for the implicit default-workspace membership will not see it in the response. The omission is part of how the call works. That membership is excluded from the list produced by `GET /v1/organizations/workspaces/{workspace_id}/service_accounts`, the endpoint called List Service Account Workspace Members.